**Surely one little timestamp in a cached system prompt can't matter much to my Claude API bill?**

It can matter a lot, because one changing value forces the whole cached prefix to be written again. The Claude Cookbook's cost optimization guide, published August 9, 2026, measured this on an insurance-claims agent with roughly 13K tokens of system prompt and tool definitions. With the timestamp at the top of the cached system block, two calls cost $0.1712 and both paid a cache write. After the timestamp moved into the user turn, the same two questions cost $0.0966, which was 44% cheaper. The second call read 12,969 tokens from the prompt cache instead of writing them again. Those figures came from one recorded run, and model outputs are nondeterministic, so your costs may differ.